**The `apify-ultimate-scraper` skill**

`apify-ultimate-scraper` is a skill in the Apify plugin for Claude. The plugin's listing describes it as a "Universal AI-powered web scraper for any platform." The platforms named for it include Instagram, Facebook, TikTok, YouTube, LinkedIn, X/Twitter, Google Maps, Google Search, Google Trends, Reddit, Airbnb and Yelp.